The **Custom blocked prompt message** field accepts up to 500 characters that Claude Enterprise Inference hooks append to a denial error. Inference hooks hold requests for a verdict from your AI security server, and the end user sees this error when the server denies a request or a file. Organizations typically use the text to name a contact or explain where to ask for an exception. The assembled message has the server's per-request `deny_reason` first, when there is one, followed by a blank line and your text.